A developer at a small accounting firm has been asked to automate how staff get and lose their Zoom accounts, and she wants a starting point that matches the questions people actually ask. The partner-built Zoom plugin for Claude, kept in Anthropic's knowledge-work-plugins repository on GitHub, includes an example doc for this in its rest-api skill: "User Management (Create/List/Update)", at `partner-built/zoom-plugin/skills/rest-api/examples/user-management.md`.

The doc targets the common forum clusters around "how do I list users / create users / search users". It covers four common tasks: listing users with pagination, creating a user, updating a user's type or license, and deactivating or deleting users. For her project, creating a user covers new hires, updating type or license covers role changes, and deactivating or deleting covers departures.